Kenji runs a small conference and is building a Model Context Protocol (MCP) tool that asks speakers for a contact address. He wants the field to expect an email address and to suggest the one he already has on file.

MCP elicitation lets a tool request information on demand, and its `StringSchema` describes text fields. SEP-1034 (created 2025-07-22, Final) defines it in TypeScript like this:

```typescript
export interface StringSchema {
  type: "string";
  title?: string;
  description?: string;
  minLength?: number;
  maxLength?: number;
  format?: "email" | "uri" | "date" | "date-time";
  default?: string; // NEW
}
```

Only `type` is required. Kenji sets `format` to `"email"` and places the known address in `default`, the optional string field that SEP-1034 added. The other permitted formats are `"uri"`, `"date"` and `"date-time"`. Because the proposal is a historical record, he should verify the shape against the current MCP specification.